The tres-onboarding skill in the TRES Finance plugin for Claude Code has Claude gather three pieces of context up front, asking in plain text without widgets or forms. Claude asks for the name of the entity, customer or account; for any wallets or exchange accounts the user already has ready, whether as a file, a list or another form; and whether the user has a target date in mind for the onboarding.